The DCF Sensitivity Analysis figure in the initiating-coverage skill's report template (equity-research plugin, Anthropic's anthropics/financial-services repository) carries a "CRITICAL FORMAT" label. Expressed in dollars per share, it must be a two-way heat map table of weighted average cost of capital (WACC) against terminal growth rate. Cells are color coded green for higher values, yellow for mid values and red for lower values, and a source line follows. The example grid runs WACC from 8.0% to 12.0% down the rows and terminal growth from 2.0% to 4.0% across the columns.